**Mapping admin duties across departments**

Before a company-wide rollout, an operations manager named Tobias drafts a spreadsheet of who should handle which part of Claude administration, with a "look" column and a "change" column for each duty. Some cells won't have a matching setting.

Custom roles on Claude Enterprise plans divide admin permissions into eight areas:

| Area | Levels offered |
|---|---|
| Identity & Access | View, Manage |
| Billing | View, Manage |
| Analytics | View only |
| Privacy | View, Manage |
| User Management | Manage only |
| Libraries | View, Manage |
| Directory management | Manage only |
| Claude Design Admin | Manage only |

Tobias can't plan a read-only version of User Management, Directory management, or Claude Design Admin, and Analytics has no Manage level. He sets the areas on a role's Permissions tab, and they apply only to members whose role is "Custom."